`project_ids[]`, the project filter on the Claude Compliance API's remote session list (`GET /v1/compliance/apps/sessions/remote`), works only while the named projects hold at most 5,000 sessions in total. Beyond that, the endpoint returns a 400 `invalid_request_error` whose message starts with `The projects in project_ids[] have too many sessions to list by project.` Either send fewer projects, or list without the filter and match on each session's `claude_project_id`, bearing in mind that the unfiltered list omits some sessions.